**Telling the Python client which rule, organization and workspace apply**

Besides an identity token, a Workload Identity Federation exchange for the Claude API names a federation rule, an organization, a service account and a workspace. An EKS pod can keep these IDs in environment variables and pass them on in Python:

```python
federation_rule_id=os.environ["ANTHROPIC_FEDERATION_RULE_ID"],
organization_id=os.environ["ANTHROPIC_ORGANIZATION_ID"],
service_account_id=os.environ["ANTHROPIC_SERVICE_ACCOUNT_ID"],
workspace_id=os.environ.get("ANTHROPIC_WORKSPACE_ID"),
```

Only the workspace line uses `.get`. All four are keyword arguments, together with `identity_token_provider`, of the SDK's `WorkloadIdentityCredentials`. Once a client is built with those credentials, messages are sent with the ordinary `client.messages.create(...)` call.